Local and remote session endpoints in Anthropic's Compliance API page with tokens: `next_page` from one response becomes `page` in the following request. Sessions are listed newest first, and session messages are oldest first by default. These endpoints do not return `has_more`, which sets them apart from the other paginated Compliance API endpoints. A client stops once `next_page` is `null`.